**`mcpServers` entry for DBHub in the TypeScript Claude Agent SDK**

In the TypeScript Agent SDK, an `mcpServers` entry named `postgres` starts the DBHub MCP server with `npx` and hands it `--config dbhub.toml` in place of a connection string. `allowedTools` permits its SQL tool. The `dbhub.toml` file sets `readonly = true`, so writes are rejected.

```typescript
import { query } from "@anthropic-ai/claude-agent-sdk";

for await (const message of query({
  prompt: "How many users signed up last week? Break it down by day.",
  options: {
    mcpServers: {
      postgres: {
        command: "npx",
        args: ["-y", "@bytebase/dbhub", "--config", "dbhub.toml"]
      }
    },
    allowedTools: ["mcp__postgres__execute_sql"]
  }
})) {
  if (message.type === "result" && message.subtype === "success") {
    console.log(message.result);
  }
}
```